**`access: "read_only"` on a self-hosted worker**

`access: "read_only"` on a memory store attached to a Claude Managed Agents (beta) session changes how `EnvironmentWorker` configures the file tools. The SDK worker places that store's local directory in `read_only_roots` (TypeScript: `readOnlyRoots`; Go: `ReadOnlyRoots`), an `AgentToolContext` option. From then on, `write` and `edit` refuse any path under the directory. Keep the limit in mind: this is a file tool guardrail, not a sandbox, and `bash` is not constrained by it.